**Cleaning up a chaotic shared drive**

Gloria manages IT for an architecture firm whose "incoming" folder holds thousands of drawings, duplicates and empty files. Interns sort it by hand each summer, and she wants a tool that does the job while she watches its progress.

A managed agent on Claude Platform suits this kind of long-running, file-touching task. It is an agent loop that runs on Anthropic's infrastructure rather than the firm's server. For a file share cleanup, the agent reads a spec of the target directory structure, walks the messy folder, and moves files into the right project folders. It archives duplicates and zero-byte files, and it flags anything that it can't confidently place.

All of this happens in a session, a single run of the agent, which can last for minutes against thousands of files. A dashboard that consumes the session's event stream shows Gloria the agent's activity live.